**Which Zoom plugin skill covers which part of an AI chat bot**

Each job in the AI-powered Team Chat bot use case of the Zoom plugin (knowledge-work-plugins repository, Anthropic) maps to a skill. Chatbot functionality comes from the primary skill, `zoom-team-chat`. Creating meetings and managing users falls to `zoom-rest-api`. When a build needs user authentication flows, the optional skill for it is `oauth`. Advanced meeting integrations, also optional, belong to `zoom-meeting-sdk`. Of the four skills, two carry the optional label.